**The Salesforce Development Plugin: An Overview**

Salesforce Development is a plugin in the Claude marketplace. Its listing calls it the foundation plugin for building apps and agents on the Salesforce Platform. The work it covers falls into six areas: metadata authoring, Apex, deploy/retrieve with safety gates, security review, reporting, and discovery of what is installed in an org compared with what is available there.

The plugin carries the Verified developer tier. In the marketplace, that label means a plugin comes from a developer whose identity Anthropic has verified.

**What happens in a project.** According to the listing, the plugin begins working when a developer opens Claude Code in a Salesforce DX project. It detects the environment automatically and injects org context, an org being the Salesforce environment that the project is connected to. From there it assists through three channels: validated skills, the Salesforce CLI (Salesforce's command-line tool), and MCP servers that Salesforce hosts.

**The order of resolution.** Those three channels are ranked, and capabilities resolve in three tiers:

1. Skills come first.
2. The Salesforce CLI comes second.
3. Salesforce MCP comes third.

**What runs locally.** Separately from the Salesforce-hosted MCP servers, the plugin includes three components that are each marked as running on the user's own computer. They are Salesforce API Context, Salesforce LSP and Salesforce Metadata Experts.